**`--agent` in Claude Code**

The `--agent` flag specifies which agent the current Claude Code session uses. You give it the agent's name, and the choice overrides the `agent` setting for that session.

```bash
claude --agent my-custom-agent
```

It is distinct from the similarly named `--agents` flag, which defines custom subagents through JSON. The singular `--agent` selects an agent for the session, and the plural form supplies definitions.